Each census page that a genealogy agent fetches adds roughly 10,000 tokens to its conversation. The agent runs on Claude Haiku 5.5 with the Messages API, and its developer already enabled compaction at a token threshold, which shrinks the conversation once it reaches a set size. She left the setting untouched, and requests late in a search are still expensive.

The default `trigger` is 150,000 tokens, while Claude Haiku 5.5 bills every token of a request, output included, at 5 times the price once the prompt passes 100,000. The `trigger` belongs a little below 100,000 minus the largest growth between requests.

Anthropic tested Claude Haiku 5.5 with 10,000-token turns, and a `trigger` of 90,000 cost 70% less per request than the default. That result is internal and directional, so she should measure her own largest jump between requests before choosing a value.